On every rebuild, a developer at a wedding-photography platform reuses the same tag and lets Docker pick the laptop's architecture. The containers belong to an MCP tunnel in Claude Enterprise and need the office forward proxy's certificate authority (CA) added.

Both habits should change. Give each build a new tag, and set `--platform` to match the nodes or host that will run the image. Build from the published image's verified digest, in the directory holding the Dockerfile and `forward-proxy-ca.crt`, then push to your registry:

```bash
docker build --platform linux/amd64 --build-arg IMAGE=us-docker.pkg.dev/anthropic-public-registry/images/tunnel-gateway@<gateway-digest> \
  -t registry.example.corp/tunnel-gateway:<chart-version>-1 . &&
  docker push registry.example.corp/tunnel-gateway:<chart-version>-1
```

Replace `linux/amd64`, `<gateway-digest>`, `registry.example.corp` and `<chart-version>-1` with your values. The command for `tunnel-client` has the same shape, with that image name and `<client-digest>`. Run only the builds that your choice of inspected connections requires.